The Common Room `watchlist` skill builds its champion set, the contacts it tracks for job moves, by proposing what the workspace already has. The options are contacts tagged "Champion" or similar, a Champion or Economic Buyer Spark persona, contacts on closed-won opportunities, power users by product usage, or a segment the seller names. Tags are looked up with the commonroom_list_objects tool using objectType Tag. The closed-won option applies only if Salesforce opportunities are mapped in the workspace.